Joining usage rows to an internal catalog by name worked fine for a developer at a translation agency, until the join began dropping the agency's own add-ons and the totals shrank.

The agency had set up customer-managed encryption keys (CMEK) on Claude Enterprise, which changes admin analytics for skills and connectors in both the claude.ai analytics dashboard and the Claude Enterprise Analytics API:

- Usage in chat is left out, including chat in the unified Claude experience, which brings chat and Cowork together.
- Custom connector names are hidden.
- Custom skill and custom plugin names are replaced with a placeholder.

A join on those names can no longer match. Two other signals are also gone: Claude smart reports are off regardless of the organization's settings, and members cannot rate Claude's responses with thumbs up or thumbs down.